Rewriting push notifications for a parking app is light work, and the developer wants Claude Sonnet 5.6 to spend as little deliberation on it as possible. First she tries switching reasoning off, then capping it with a token count. The Claude API answers both with a 400.

Claude Sonnet 5.6, Claude Opus 5.6 and Claude Opus 5.5 always think. On these three models, omitting `thinking` and sending `{"type": "adaptive"}` are equivalent, and those are the two valid choices. `{"type": "disabled"}` fails at every effort level, and so does a thinking budget. The control for depth is `output_config.effort`, whose default on these models is `medium`. Lowering it suits a simple rewrite, shown here in the Python SDK with Claude Opus 5.6:

```python
response = client.messages.create(
    model="claude-opus-5-6",
    max_tokens=1024,
    output_config={"effort": "low"},
    messages=[{"role": "user", "content": "Shorten: your parking session ends in 10 minutes."}],
)
```